**How to set up a first week-ahead briefing in Claude Cowork**

These steps follow the Claude Academy use case "Prep call look-ahead," a roughly 10-minute workflow in Claude Cowork that yields agendas and context for all of next week's meetings.

1. **Connect your tools.** Claude does more when it works directly with your systems, so add one connector for every tool you want it to use. Permissions and access remain under your control.

2. **Create the working folder.** Name it in the form Week-of-<date>, such as Planning / Week-of-2026-04-27, and point Claude at it. The week-ahead doc, the agenda for each meeting and the prep notes you write during the week all land in this folder. A Friday retro can then read directly from it.

3. **Create a project if this is a weekly habit.** Make the project from the parent folder, which is Planning in the example above. Your agenda format and prep preferences then stay attached from week to week.

4. **Send the prompt.** With the Week-of folder showing in Cowork's chat bar, paste this text:

```
Look at my calendar for next week. For each meeting, pull the context: the last time we met, related Slack threads, attached or mentioned docs, and open items I owe them. Draft a one-paragraph agenda for each and flag the three I most need to prep for. Write it all to a single week-ahead doc for Sunday night.
```

The result is one week-ahead document, with a short agenda per meeting and three meetings marked as the prep priorities.